Hand-written timing logs around every Claude call were cluttering a fitness-coaching app. The Claude API can instead emit an OpenTelemetry span for each model request and each tool use that it runs, once the organization has a telemetry destination: an OTLP endpoint and its credentials. With admin credentials, the Anthropic Python SDK creates one:

```python
import anthropic

client = anthropic.Anthropic()

destination = client.organization.telemetry_destinations.create(
    endpoint_url="https://gateway.example.com/otlp",
    headers={"authorization": "Bearer YOUR_OBSERVABILITY_API_KEY"},
    traces={"content_mode": "metadata_only"},
    workspaces={"type": "all"},
)

print(destination.id)
```

The URL and header are placeholders for the observability platform's own values. This call selects metadata-only spans from all workspaces, and the returned object carries an `id`. On the Claude API platform, a Console Admin API key is always refused for this call, and other API keys are refused by default. After delivery, the chosen service holds the traces outside Anthropic, under its own retention and access controls.